When HIPAA eligibility is a condition for a project, the useful check is whether a status covers one component or all of them. For Claude's beta product that runs agents in sandboxed sessions, it covers all of them. Cloud sandboxes, the fresh containers created per session, have no separate standing. The "Not eligible" HIPAA status is attached to Claude Managed Agents and to each of its sub-features.